A developer is building a calendar app in which each person signs in with their own Zoom account. To list someone's meetings, he assumes he should look up their ID first and put it in the address.

For this kind of app, that is the wrong move. The Zoom Plugin, a partner-built Claude plugin in Anthropic's knowledge-work-plugins repository, explains in its API Architecture reference that Zoom REST API paths accept the keyword `me` in place of `userId` or `accountId`, and that its behavior varies by app type. In a user-level OAuth app, `me` resolves to the authenticated user, and the app must use it, because providing a `userId` causes an invalid token error. His requests should look like this:

```bash
GET /v2/users/me
GET /v2/users/me/meetings
```

Other app types follow different rules; Server-to-Server OAuth apps, for instance, must not use `me`.